Three nightly jobs in a row were skipped at a used-bookstore chain after a configuration typo. The job always calculates its start date as "15 days before now," and the developer suspects that skipped nights need different arithmetic.

They do. An integration that reads Security posture activities from the Compliance API Activity Feed on Claude Platform runs a daily re-read with a 15-day window, which catches activities that become queryable late. It should record the start time of each daily re-read that completes. If more than a day has passed since the latest recorded start, the next daily re-read sets `created_at.gte` to 15 days before that start, rather than 15 days before the current time.

With a latest recorded start of `2026-11-20T02:00:00Z` and a resumed run three days later, the filter is:

```text
created_at.gte=2026-11-05T02:00:00Z
```